**`user.interrupt`, `user.custom_tool_result`, `user.tool_result`, `user.tool_confirmation`: the allowed four**

These four client events are the only ones that a Claude Managed Agents (beta) session takes while its list cost is at or over its budget. What they share is that they settle work already in progress. Any event that would begin new work is refused, `user.message` being the familiar case. The refusal is a 400 error, and it names the accepted events. New work becomes possible again after the budget is changed or removed through a session update.